# Editorial review: citing numbers from Anthropic's September 2026 discernment study

A colleague drafted this sentence for a training deck, citing the Anthropic Education Report "How people check Claude's work" (2026-09-10), an interview study of Claude Academy participants:

> "All 129 people surveyed are daily users, and AI users in general are most confident about spotting incomplete answers."

**Comment 1: 129 is not the survey count.** That is how many participants started an interview. Only 94 completed it in full, including the survey module. The open-ended accounts were analyzed from all 129 transcripts, because a partial interview frequently still held a meaningful work story. Survey figures rest on the smaller group who reached the survey, between 95 and 98 people depending on the item.

**Comment 2: daily use was common, not universal.** With n=95, 63 respondents reported daily use, and 62 reported six or more months of experience with AI tools. Each figure is roughly two thirds of the respondents.

**Comment 3: the confidence ranking is reversed.** Judging completeness received the lowest self-rated confidence, a mean of 3.5 on a 5-point scale. Knowing when to verify came highest at 3.9, and judging correctness fell between them at 3.7.

**Comment 4: "AI users in general" overreaches.** The sample skews experienced and technical, and the authors make no prevalence claims about AI users broadly.

Suggested rewrite:

> "Among 95 Claude Academy survey respondents, 63 reported daily use. On a 5-point scale, they rated their confidence highest for knowing when to verify (3.9) and lowest for judging completeness (3.5)."